`anthropic[aws]`, `@anthropic-ai/aws-sdk` and `Anthropic.Aws` are what Python, TypeScript and C# projects install to get the beta SDK client for Claude Platform on AWS. Go uses the `aws` package under `anthropic-sdk-go/v2`. PHP and Ruby install two packages each, the Anthropic SDK together with an AWS library. The commands, one for each language, are below.

```bash
# Python
pip install -U "anthropic[aws]"
# TypeScript
npm install @anthropic-ai/aws-sdk
# C#
dotnet add package Anthropic.Aws
# Go
go get github.com/anthropics/anthropic-sdk-go/v2/aws
# PHP
composer require anthropic-ai/sdk aws/aws-sdk-php
# Ruby
gem install anthropic aws-sdk-core
```